A podcast transcription startup estimates its agent's spend in a spreadsheet by guessing prompt sizes. The developer wants numbers comparable with Anthropic's results for context editing, compaction and pruning.

Claude API responses carry usage fields, and Anthropic priced its context lifecycle measurement from them. It took the reported token counts, applied Claude Sonnet 5's list prices, and averaged three runs per setting. Cache writes were priced at $2.50 USD per million tokens and cache reads at $0.20 USD per million tokens. At those rates, 100,000 tokens written to the cache cost $0.25 USD, and one million tokens read from it cost $0.20 USD.

The startup can replace its guesses with logged usage fields and price writes and reads separately. Both rates are the ones used for Claude Sonnet 5; the cache read price differs by model, so another model needs its own list prices.